Patching and security review are the fourth and fifth items on the list of metrics in Anthropic's "Seven security projects for defenders to start now" (December 18, 2026). Author Michael Moore suggests tracking patching by the median time from disclosure to a verified fix in production. For security review, his suggested metric is the share of repositories that have both a required agent review and a current threat model.